An insurance claims tool emails the adjuster "Review finished" the moment the agent's session goes idle. Some of those emails go out while hundreds of claim files are still unread.

The tool uses Claude Managed Agents (beta), where an agent can start a workflow run, a background execution of a program that runs many agents and combines their output. With runs involved, an idle status alone doesn't mean the work is done. Two conditions must both hold:

1. Every run the client saw created (`workflow_run.created`) has its `workflow_run.status_ended`.
2. After that, a `session.status_idle` arrives with `stop_reason` `end_turn`, and the client's own request, such as an interrupt, didn't cause it.

The fix is to keep a set of open run IDs and send the email only on an `end_turn` idle that finds the set empty and didn't follow from the tool's own request.